Priya, a backend developer, is about to leave for lunch while Claude Code refactors a payments module in her terminal. She plans to follow along from her phone but can't tell whether the link to her session is live.

She started the session with `claude --remote-control`, which turns on Remote Control, the Claude Code feature that connects claude.ai/code or the Claude mobile app to a session running on her own machine. While Remote Control is connected, an interactive terminal session shows an `/rc` indicator in the footer, and the indicator links to the session on claude.ai.

A missing indicator in the footer doesn't always mean a lost connection. In fullscreen rendering, it sits at the top of the conversation, so she has to scroll up to see it. It is also hidden when the terminal is too narrow to fit it, so widening a cramped pane can bring it back.